Every Monday, an operations manager at a delivery company asks for the same chart of on-time shipments, and on busy Mondays he forgets until the team meeting has started. A calendar reminder is his current fix.

A routine in Claude Tag does this job. A routine is work that Claude repeats on a schedule, and with the data warehouse connected, Claude can run a query and post the chart every morning, or weekly for a number that the team checks each week. He asks @Claude to post on-time shipments for the previous week every Monday morning. The request should also name the format and the time zone, and he should check the channel's existing routines before adding this one.